Leila, a DevOps engineer at a media startup, needs one Claude skill's API requests to carry an extra beta header value that the rest of her Terraform configuration does not send. She also worries that editing that value might recreate the skill.

The `anthropic_beta_skill` resource of the Anthropic Terraform provider manages such a skill, a directory of files with a `SKILL.md` at its root. Its optional `betas` argument is a list of strings holding values to send in the `anthropic-beta` header, in addition to the provider's own `betas`. Changing only this list updates the resource in place, so that edit does not replace the skill.

A value may stop working later. If the API stops accepting one, Leila corrects the list and then runs:

```shell
terraform apply -refresh=false
```